# Code review: a runner for Claude Code dynamic workflows

The change adds a Python Agent SDK helper (0.2.90 or later) that starts a dynamic workflow, meaning a Claude-written JavaScript script that the runtime executes in the background to coordinate subagents.

```python
SCRIPT_PATH_RE = re.compile(r"Script file: (.+?\.js)")

async def run(prompt, options):
    path = None
    async for msg in query(prompt=prompt, options=options):
        if isinstance(msg, UserMessage):
            if match := SCRIPT_PATH_RE.search(str(msg.content)):
                path = match.group(1)
        elif isinstance(msg, ResultMessage):
            return msg.result, path
```

**Blocking: the early return.** This exits on the first `ResultMessage`, which closes the launch turn. Completion is a separate turn with its own `ResultMessage`, and the final result is in the last one. Assign `result = msg.result` inside the loop and return after it.

**Should fix: the path scraping.** Capturing the path is worthwhile, since the runtime saves the script under the session's directory in `~/.claude/projects/` and reports the location in the `Workflow` tool result. Search only `ToolResultBlock` items within the `UserMessage` instead of the whole content. Add a comment as well: the path and the task ID (matched by `r"Task ID: (\S+)"`) are plain text, and regex scraping of them is a demo convenience rather than a stable API. Callers need to tolerate `path` being `None`.

**Suggestion: show signs of life.** The helper prints nothing while agents run. A `TaskProgressMessage` arrives every few seconds, and `msg.usage.get("tool_uses", 0)`, `msg.usage.get("total_tokens", 0)` and `msg.usage.get("duration_ms", 0)` give a useful status line. For a `TaskNotificationMessage`, print `msg.status` and `msg.summary`.